Upgrading a Claude model cuts cost for some workloads and mainly buys quality for others, and a single bounded eval probe shows which case applies. That probe runs the highest cost-plausible new-generation tier at low effort against a pre-registered minimum score. Two measured migrations split on it: the ordinary-workload eval gave a pass, while the frontier-hard eval gave a score below the minimum. In the model × effort cost walk, this first probe is called the entry cell.